# How to move a customer from zero data retention to Enterprise Frontier Safeguards

This procedure is for platforms on Claude Platform that offer Enterprise Frontier Safeguards (EFS) to their own customers. A platform marks a customer's user profile as eligible, and Anthropic's approval of that customer covers features such as `storage`. Sometimes a covered feature stays `inactive`.

**Check the timing of the mark first.** If you marked the customer when your organization had only the zero data retention (ZDR) terms, that mark leaves `storage` at `inactive`. The customer's EFS status can also remain `pending`. The procedure below is for this cause. Take any other cause to your Anthropic account team, or to the Anthropic sales team if you have no account team.

**Steps**

1. Complete your organization's setup, including the EFS terms.
2. Ask your account team to confirm that you can mark this customer for EFS.
3. Move the customer's ZDR requests to 30-day retention, or pause them.
4. Remove the existing mark.
5. Mark the customer again.
6. Check the customer's status.

**Two places to stop and wait**

The first stop comes after step 2. Do not start step 3 until the account team has answered, because the steps that follow end the customer's ZDR.

The second stop comes at step 6. A fresh mark is not an approval. Keep the customer's requests out of any workspace with EFS on until Anthropic has approved the user profile, and move them only after that.